**Proving a saved count comes back after `/clear`**

Ibrahim's Claude Code mod stores a count, yet the pane showed zero after `/clear`. He added a `classic.SessionStart` hook that reloads the value and now wants a test that fails if someone removes it.

The TypeScript test stubs the store with `7`, fires the event that follows `/clear`, draws the pane and looks for the number:

```typescript
import { expect, test } from 'claude-code/testing'

test('the saved count comes back after /clear', async ($, on) => {
  on('store.get', () => ({ value: 7 }))
  on('classic.SessionStart', () => ({}))

  await $.classic.SessionStart({ source: 'clear' })

  const ui = await $.ui.mount({
    plugin: 'hello-tabs', component: 'Pane', requestId: 'hello-tabs',
    surface: 'terminal', viewport: { columns: 100, rows: 30 },
    props: { title: 'Hello tabs', isFocused: true, bodyColumns: 60,
      placement: 'inline', scroll: { offset: 0, bodyRows: 10 }, view: {} },
  })
  await ui.press({ key: 'tab-two' })
  expect(await ui.find({ type: 'Text', text: 'Count: 7' })).toBeDefined()
})
```

Under `claude plugin test`, it passes when the hook has copied the stored `7` into `$.state` before the pane draws. Without the hook, the pane draws `Count: 0`, `find` returns `undefined`, and the test fails at `toBeDefined`.